**Q: I want shallower reasoning from Claude Mythos 5.2 on easy tickets. Also, which tokenizer should my token estimates assume?**

Use the effort parameter. On Claude Mythos 5.2 and Claude Fable 5.2, adaptive thinking is always on, so you don't toggle thinking per request. What you control is thinking depth, and effort is the control for it: lower it for the easy tickets and raise it for the ones that need deeper reasoning.

For token estimates, both models use the tokenizer that was introduced with Claude Opus 4.7. Base your counts for `claude-mythos-5-2` and `claude-fable-5-2` on that tokenizer. The two models match on both points, so neither your thinking setup nor your tokenizer assumption differs between them.